The `.id(...)` and `.version(...)` methods of `BetaManagedAgentsAgentParams.builder()` identify one specific version of an agent for a Claude Managed Agents (beta) session. In Java, both values are read from the object that `client.beta().agents().create(...)` returned:

```java
var agentRef = BetaManagedAgentsAgentParams.builder()
    .id(agent.id())
    .version(agent.version())
    .build();
```

Hand the built reference to `.agent(...)` on `SessionCreateParams.builder()`. That method also accepts a plain `agent.id()`, a form that names no version.